**Delete markers versus real deletes: who does which for Sealed Safety Data in an EFS bucket?**

Two IAM roles divide that work in Enterprise Frontier Safeguards (EFS, in beta) customer-owned storage on Amazon S3.

The `maintenance` role can add delete markers to objects under `slab/`, `media/` and `slab-manifest/`. It never removes an object version.

Permanent deletion belongs to `media-erasure`, which lists `media/` and permanently deletes object versions under it. That is all the role does, so its permissions don't extend to `slab/` or `slab-manifest/`, and it has no permissions on the bucket's KMS key.

For both roles, the permissions apply equally to the matching prefixes under `safeguards-data/`.